### `apiUsage` in the `getContextUsage()` response (TypeScript Agent SDK)

`apiUsage` holds the usage from the latest API response in the result of the TypeScript Agent SDK's `getContextUsage()`. It is not a running total for the session. The value is either `null` or an object with four numbers: `input_tokens`, `output_tokens`, `cache_creation_input_tokens` and `cache_read_input_tokens`.

```typescript
// q is the Query object that query() returned
const usage = await q.getContextUsage();
if (usage.apiUsage !== null) {
  console.log(usage.apiUsage.input_tokens, usage.apiUsage.output_tokens);
}
```